**How the advisor timing block defines substantive work**

Anthropic's suggested timing block for the advisor tool (beta, `advisor_20260301`, Claude Messages API) sorts an executor model's activity into two kinds. Orientation covers finding files, fetching a source and seeing what's there. Substantive work covers writing, editing and declaring an answer. The block tells the executor to finish any needed orientation, then call the stronger advisor model, and to do so "before writing, before committing to an interpretation, before building on an assumption."